# Code review: request parameters in a Compliance API exporter

A pull request adds two Python helpers that build query parameters for the Claude Compliance API. One filters the local session list (`GET /v1/compliance/apps/sessions/local`), and the other fetches the next Activity Feed page.

```python
def session_filter():
    return {"created_at[gte]": "2024-03-01T00:00:00"}

def next_activities(n, types):
    return {"activity_types": types, "after_id": f"activity_{n}"}
```

**Filter name.** `created_at[gte]` is not defined here. The API refuses unknown parameters with a 400 `invalid_request_error` instead of skipping them, and for a near miss it suggests the right name: `Unknown query parameter: 'created_at[gte]'. Did you mean 'created_at.gte'?` Range filters take a dot. The bracket style is correct for the Safety Cases API, as in `updated_at[gte]`, which is the exception.

**Timestamp.** After the rename, the value still fails, because the local session list requires an offset: `created_at.gte: Input should have timezone info`. Send RFC 3339 with `Z` or `+00:00`.

**Array filter.** `activity_types` lacks its suffix. Array filters end in `[]`, so the defined name is `activity_types[]`.

**Cursor.** `after_id` is assembled by hand. Cursors are opaque strings and should be copied from the previous page's `first_id` or `last_id`, never constructed from object IDs. If the value is neither an issued cursor nor a well-formed activity ID, the Activity Feed echoes it in a 400 such as `Invalid activity_id format: 'activity_invalid123'`. The chat and chat message endpoints report an undecodable cursor as `Invalid pagination cursor for 'after_id'`. The helper also needs to stop once `has_more` is `false`.

Revised version, where `previous` is the prior page's parsed JSON body:

```python
def session_filter():
    return {"created_at.gte": "2024-03-01T00:00:00Z"}

def next_activities(previous, types):
    if not previous["has_more"]:
        return None
    return {"activity_types[]": types, "after_id": previous["last_id"]}
```